A bike shop owner has a popular helmet back on the shelves and a winter discount starting next week. She needs emails that show the products, state the deal correctly and tell readers what to click.

The `design-promo-email` skill, part of the Email Design & Copy - Automations.app plugin in the Claude marketplace, is made for this work. It builds branded HTML for ecommerce sales, product launches, seasonal campaigns, discounts, restocks or product announcements. Her helmet email is a restock, and her winter offer is a seasonal campaign with a discount. The plugin's listing says the skill builds these emails with accurate offers, product imagery and clear calls to action, meaning the prompts that tell a reader what to do next.